**How to work through the tiers in Anthropic's "Zero Trust for AI Agents"**

These steps follow the advice that Anthropic's guide gives to architects and engineers who secure AI agent deployments. The guide organizes its controls into a three-tier framework meant to accommodate different organizational needs.

1. **Fix the goal.** The guide condenses Zero Trust for agents into three instructions: "Verify every agent action, grant minimum necessary permissions, contain damage when compromise occurs."

2. **Begin at Foundation.** This is the tier at which the guide says to start.

3. **Meet the raised entry requirements.** Because of AI-accelerated offense, the guide says, the floor of the Foundation tier is higher than it was. Put in place short-lived tokens, cryptographically rooted identity, identity-based isolation, and automated first-pass triage. The guide calls these "entry requirements, not aspirations."

4. **Validate your controls.** The guide's sequence for engineers places validation after starting at Foundation and before advancing.

5. **Advance as you grow.** Move through the tiers systematically as deployments scale and risk increases.

6. **Keep one question on every design review.** The guide advises treating what it calls the "impossible vs. tedious" test as a standing design review question.

7. **Keep revising.** The guide describes the tiers as "a roadmap, not a finish line." Its reason is that threats evolve and controls must advance with them, so reaching a given tier does not end the work.